`inferenceProvider` and `inferenceBedrockBaseUrl` determine whether a Claude Desktop device qualifies for `/resume` of a Claude Code session saved on an SSH host. The device must send requests straight to Amazon Bedrock: `inferenceProvider` is `bedrock` or `mantle`, and `inferenceBedrockBaseUrl` is unset or names Amazon's own Bedrock endpoint. A proxy or gateway address doesn't count and hides `/resume`. Identity provider sign-in needs a proxy address, so it doesn't qualify.